**Preparing query data for scANVI label transfer**

Query preparation in the scvi-tools skill's label transfer reference, part of Anthropic's bio-research plugin, carries one warning marked critical: the query must use the same genes as the reference. The unannotated query `adata_query` is subset to `adata_ref.var_names`, the genes of the reference atlas. Reference genes missing from the query are added with zero expression and reordered to match the reference, with the concatenation itself left as a comment in the example. Counts then go into a `counts` layer.

```python
adata_query = adata_query[:, adata_ref.var_names].copy()
missing_genes = set(adata_ref.var_names) - set(adata_query.var_names)
adata_query.layers["counts"] = adata_query.X.copy()
```